# How to start the hosted research agent and send it a first prompt

The Claude Cookbook notebook "Hosting your agent" (May 22, 2026) deploys a Python research agent built on the Claude Agent SDK. Its tier 1b, called hybrid, puts a small FastAPI server in the Docker container so that the agent runs as a long-lived process and accepts prompts over HTTP.

**1. Build and start the container.** Docker Compose builds the `research-agent` image and runs it in the background. The agent then answers on `http://localhost:8000`.

```bash
cd hosting/docker && docker compose up --build -d
sleep 3
```

**2. Confirm that it is up.** The health endpoint replies `{"status":"ok"}` once the container has started.

```bash
curl -s http://localhost:8000/health
```

**3. Send a prompt.** Pick a session ID yourself and place it in the URL path; `demo-1` is used here. The request body is JSON with a `prompt` field.

```bash
curl -N -s -X POST http://localhost:8000/sessions/demo-1/messages \
  -H 'Content-Type: application/json' \
  -d '{"prompt":"What are the three most interesting AI agent trends right now?"}'
```

The reply is a `text/event-stream` of SDK messages. Keep the `-N` flag: it turns off curl's buffering, so each event shows in the terminal at the moment it arrives.

**Warning.** No credential appears in step 3 because this server performs no authentication. It validates the format of the session ID and otherwise trusts whoever calls it. Authentication belongs to a gateway placed in front of the container, and tier 3 of the notebook (Kubernetes) shows where that gateway goes.